A working folder is optional for the Claude Cowork message sweep, the workflow that groups unread Slack, Teams and Gmail messages by topic, because the sweep runs almost entirely through connectors. If the user gives Claude access to a notes folder in the Claude desktop app, such as Notes / Inbox-Sweeps, each day's sweep is saved there as a file that can be searched later, for example `sweep-2026-04-24.md`. With no folder, the sweep stays in the chat.